**Q: Weird pattern in our billing dashboard: the agent runs tools cheaply for a while, then a human chimes in with a sentence and cache writes shoot up. Thinking is on. Is my serialization broken?**

Check the model version before hunting for a bug. On the Claude API, a spike in `cache_creation_input_tokens` (tokens written to the prompt cache) on turns where a plain user message follows tool use is the signature of thinking-block stripping. Opus models before 4.5, Sonnet models before 4.6 and Haiku models through 4.5 remove previously cached thinking blocks on such a turn, and all messages after the first removed block fall out of the cache. Opus 4.5 and later, Sonnet 4.6 and later, and Claude Haiku 5.5 keep those blocks by default.